**The tool call test after an MCP tunnel domain or ID correction**

The tool call test comes after you deploy a corrected domain or ID to a Claude Enterprise MCP tunnel, and it applies to both kinds of server certificate. Before the test, you carry out one set of deployment steps only: those for your own server certificate, or those for a certificate that the setup component issues. Don't combine the two sets. For a research preview tunnel, the procedure is valid from release 3.0.0 onward.